A mismatch between hook runs and started sessions is expected in Claude Code self-hosted environments (public beta, Team and Enterprise plans). Runner capacity greater than one, warm pools, and a repeat spawn of a runner for one session each pull the counts apart. The runner's `claude_code_self_hosted_runner_sessions_started_total` tracks session child processes, while the autoscaling orchestrator tracks its own invocations of the `spawn-runner` hook, sorted into `ok`, `retryable` and `non_retryable` outcomes. That second counter is `claude_code_self_hosted_orchestrator_spawn_hooks_total{result}`, and the two should not be compared.